Discounts don't reach backward: once usage has happened, no discount can be applied to it. For that reason, a company that has a discount in place needs to contact its account representative, at Anthropic or at Google Cloud, ahead of signing up. The company should also expect to end up with an extra organization. Any Anthropic organization it already has, such as a Claude Enterprise one, stays separate from the new one created for the Google Cloud project during setup of Claude Models on Google Cloud (Anthropic managed).